"Will the system pick the bigger model when the question is hard?" asks a developer working on a car-maintenance app for iPhone. It tags service receipts, a light task, and also reasons through long fault descriptions. She has been searching for a setting that routes between the two automatically.

In Claude for Foundation Models, the beta Swift package for Apple's Foundation Models framework on the OS 27 betas, that decision belongs to the app. Each `LanguageModelSession` receives whichever model the code passes to it. Receipt tagging can use a session built on Apple's on-device model, which is fast, works offline, and is sized for lightweight work. Diagnosis can use a session given Claude:

```swift
let model = ClaudeLanguageModel(
  name: .opus5_5,
  auth: .apiKey(ProcessInfo.processInfo.environment["ANTHROPIC_API_KEY"] ?? "")
)
let session = LanguageModelSession(model: model)
```

Switching a feature between the two means swapping the `model:` argument. The `.apiKey` credential is for development.